**Per-meeting archiving endpoints in the Zoom Meetings API**

`/past_meetings/{meetingUUID}/archive_files` addresses one meeting's archived files in the Zoom Meetings API, according to the reference in the partner-built Zoom plugin (anthropics/knowledge-work-plugins). GET on that path fetches the files and DELETE removes them. A related Archiving operation, keyed by `meetingId` instead of `meetingUUID`, gets a meeting's archive token for local archiving. Methods, paths and operation IDs:

```
GET     /past_meetings/{meetingUUID}/archive_files        getArchivedFiles
DELETE  /past_meetings/{meetingUUID}/archive_files        deleteArchivedFiles
GET     /meetings/{meetingId}/jointoken/local_archiving   meetingLocalArchivingArchiveToken
```